**The `text` block can be missing on Claude Opus 5.6**

A `text` block is not guaranteed in every Claude Opus 5.6 response on the Messages API. When the model gives its answer through a tool, such as a tool that sends a message to the user, its response to that tool's result might contain no `text` block at all. Code should confirm that the block is present before trying to read it.